An engineering manager, Dmitri keeps a Claude project for his team's design reviews. It was created a year ago, and he wants to know what keeps it from being swept away now that his company limits how long projects are stored.

Under custom data retention on a Claude Enterprise plan, a project's clock starts from the time the project was last updated, not from its creation. Updates include creating a chat in the project and modifying the project knowledge base. When a teammate starts a new design review chat there, or Dmitri revises the knowledge base, the period counts from that moment. If the project goes without an update until its period ends, it is deleted permanently, together with the chats and artifacts inside it.